**Quick check: can the category of a refusal be the reason that server-side fallback did nothing?**

It can, in two separate ways. First, the Claude API's server-side fallback, which retries declined requests on another model, excludes certain refusal categories and never retries them. Second, when you set server-side fallback to `"default"` (default routing), some categories have no recommended model. Either way, the refusal is returned to you with `stop_reason` set to `refusal`. Read `stop_details.category` to see which category you got. Exclusion is the more common of the two causes. Retry on another model yourself only if the category allows it.